Prompting at the right altitude is advice that Anthropic's "Improving frontend design through Skills" (November 12, 2025) carries over from its context engineering blog article. It means avoiding two extremes. Low-altitude prompting is hardcoded logic, such as specifying exact hex codes. High-altitude prompting is vague guidance that assumes shared context. Anthropic says detailed technical instructions are not required, and that targeted language engaging the model to think more critically about the design axes is enough to elicit stronger outputs.